An agent session on Claude Fable 5.2 may run for hours, and along the way one of its requests could be refused by a classifier. The application has a way forward: it can handle the refusal and send the request again, this time to a Claude model other than `claude-fable-5-2`. Claude Platform calls that retry a fallback and treats it under "Refusals and fallback".